**Following the identifiers through a Claude tool exchange**

Tool traffic in the Claude Messages API is held together by IDs, and tracing them explains most of what a `tool_use` response means.

**`id` on a client call.** A `tool_use` block asks your code to run something. Its `name` and `input` say what to run, and its `id` comes back as `tool_use_id` on your `tool_result`. When a request enables Resumable Messages (beta), the calls can sit in earlier responses of the turn, so the latest `content` may not hold them all.

**`id` on a server call.** A server tool such as `web_search` appears as a `server_tool_use` block with an id like `srvtoolu_01HxbWnMRmbWyMfUtJKC45rA`. It can share a response with a client call like `toolu_01PjgRJLbXrXEMZwDNYLnBqk` for `run_command`. When both belong to one group of parallel tool calls, the API returns before running the server tool, letting the client tool go first.

**`tool_use_id` on a server result.** If a block such as `web_search_tool_result` carries the server call's `id`, that call has run. A `server_tool_use` or `mcp_tool_use` block with no such partner is still waiting, and the missing partner is the sole evidence. For a server tool that Claude called directly, the partner arrives as the first block of the next response. Call and result therefore live in different messages: keep the first response, your `tool_result` message and the next response separate, in that order.

**`caller` on a client call.** With programmatic tool calling, code running in the `code_execution` tool issues the client call, and `caller` names that `code_execution` block. This code is already underway and paused, unlike a deferred server tool, and your results resume it.

**`id` in `container`.** Programmatic tool calling also requires passing this value back in the follow-up request.